**Artifacts page: silent failures when an MCP App isn't listed**

The Artifacts page in Claude (claude.ai/artifacts) can list an MCP App whose connector has a tool marked as a global entry point, a mark that lets people open the app without asking Claude. When the page leaves an app out, Claude displays no error. The first troubleshooting step is to refresh the connector's tools list. After that, a developer checks the listing conditions one by one: the marked tool's `_meta`, the connector, the user's account, and the user's organization.